**Steps versus outcome: when to use each with Claude**

Steps and outcomes are two ways to prompt Claude: steps spell out the method, while an outcome describes the desired result. According to AI Fluency for Scientists (beta) on Claude Academy, neither way is always better. Give steps when the method matters, such as a protocol that must be the same every time. Give the outcome when you can say what success looks like and you are open to a better method.